Every request from Claude lands in the "unknown tool" branch of a language school's enrollment agent, which looks for a tool named `computer` and then reads an action from the input. The agent has just moved to the computer use toolset `computer_toolset_20260801`, where each action is a member tool with its own name:

```json
{
  "type": "tool_use",
  "id": "toolu_01A9r5kQm2LxWc7vT3nZ4bJs",
  "name": "left_click",
  "toolset_name": "computer",
  "input": { "coordinate": [500, 300] }
}
```

The loop should dispatch on `name` together with `toolset_name`. Member inputs no longer have an `action` field, while the remaining fields, such as `coordinate`, are unchanged from the earlier versions.

Replies need a matching edit. Each `tool_result` that answers a member call carries `"toolset_name": "computer"`, and its content is limited to `text` and `image`.